# How to run a Claude Code goal from the command line

A goal in Claude Code is a completion condition, set with `/goal`, that Claude keeps working toward turn after turn. The command works in non-interactive mode, in the desktop app, and through Remote Control. These steps cover the non-interactive case.

**1. Start the loop in one invocation.** Pass the `/goal` command to `claude -p`, and add auto mode so that Claude can edit files:

```bash
claude -p "/goal CHANGELOG.md has an entry for every PR merged this week" --permission-mode auto
```

**2. Decide how much you want to see.** The default text output prints Claude's final response when the loop ends. A goal that takes many turns can look stuck in the meantime. To have each message emitted while the loop runs, add two flags:

```bash
claude -p "/goal CHANGELOG.md has an entry for every PR merged this week" --permission-mode auto --output-format stream-json --verbose
```

**3. Stop early if you need to.** Press Ctrl+C to interrupt the process. That ends a non-interactive goal's run before the goal resolves.

**4. Know what resuming does.** When a session ends with its goal still active, the goal returns if you resume that session with `--continue`, `--resume`, or the session picker. Two things start over: the goal's turn count and its timer both reset. Getting the goal back through the `claude --resume` picker needs Claude Code v2.1.239 or later.